Before relying on Linked billing in production, weigh its status. Claude Platform OAuth is prerelease software offered as a Beta Service, it might not suit production use, and endpoints, parameters and behavior may change while the beta lasts. In code, the beta shows up in one place: a Claude API request that includes `billing_policy` must carry the Linked billing beta header, `user-profiles-billing-2026-10-01`. Requests without `billing_policy` can leave it off.